Thirty daily headcounts added together told an operations manager that more people used the Atlassian connector in June than his company employs. Anyone active on several days had been counted once per day. The Get Connector Usage endpoint of the Claude API avoids this with its date-range mode. It is available on a Claude Enterprise plan and requires an API key with the `read:analytics` scope.

```
GET /v1/organizations/analytics/connectors?starting_date=2026-06-01&ending_date=2026-07-01
```

With a single `date`, the `distinct_user_count` field is the number of distinct users who used the connector on that day. With `starting_date` (inclusive) and `ending_date` (exclusive), it is recomputed as an exact distinct count over the window and is never a sum of per-day values. A request uses either `date` or `starting_date`, not both, so for the monthly figure he sends one range request instead of thirty daily ones.